**Troubleshooting: an invitee address ends in `@accepted-by-link.invalid`**

*Symptom.* A script reading the Compliance API activity feed (`GET /v1/compliance/activities`) finds a `claude_artifact_invite_accepted` activity whose `invitee_email` ends in `@accepted-by-link.invalid`. That activity type records someone outside the organization accepting an invitation to a Claude artifact.

*Cause.* Ordinarily `invitee_email` on this activity is the address the invitation was sent to. When the invitation is accepted with an account that has a different address, the field holds a placeholder with that ending instead.

*Finding the invited address.* Take `claude_artifact_invite_id` from the accepted activity and look for the `claude_artifact_invite_created` activity with the same ID. The created activity has the address the invitation went to. In Python, with `activities` holding the items collected from the response's `data` array:

```python
sent_to = {
    a["claude_artifact_invite_id"]: a["invitee_email"]
    for a in activities
    if a.get("type") == "claude_artifact_invite_created"
}

for a in activities:
    if a.get("type") == "claude_artifact_invite_accepted":
        email = a["invitee_email"]
        if email.endswith("@accepted-by-link.invalid"):
            email = sent_to.get(a["claude_artifact_invite_id"])
        print(email, a["invitee_user_id"], a["role"])
```

*Finding who accepted.* The recovered address shows where the invitation was sent, while `invitee_user_id` identifies the outside account that accepted it, by tagged user ID. The `role` field gives the access level granted, for example `reader`.

*A related surprise.* The invitation ID normally links the created, accepted, role-updated and revoked activities, and it survives a later re-invitation of the same address. After acceptance by an account with a different address, a re-invitation does not keep the ID, so grouping by `claude_artifact_invite_id` will not place it with the earlier activities.